What has to exist before a program can talk to an agent during a long job? A solar installer's developer is asking because quotes depend on a slow roof-shading simulation, and salespeople want cover letters drafted in the meantime.

With async tools in Claude Managed Agents (beta header `managed-agents-2026-04-01`), the setup has three steps.

First, create an agent with `client.beta.agents.create` in the Python SDK, listing the simulation as a custom tool. Keep `agent.id`, which starts with `agent_`.

Second, create a session for that agent with async tools turned on. Keep its ID, which starts with `sesn_`.

Third, pass the session ID, not the agent ID, to the event calls:

```python
session_id = "sesn_..."

with client.beta.sessions.events.stream(session_id) as stream:
    client.beta.sessions.events.send(
        session_id,
        events=[{"type": "user.message", "content": [{"type": "text", "text": "Simulate shading for the Oak Street roof."}]}],
    )
    for event in stream:
        ...
```